**Error names my retry model. Bad model ID or bad token?**

```text
fallback_credit_token: is not valid for model `{model}`
```

*The ID has no typo, I checked twice.*

Neither a typo nor a damaged token is what this message reports. In fallback credit (beta, header `fallback-credit-2026-07-01`), a refusal has a set of permitted fallback models, and the model named in place of `{model}` isn't one of them for this refusal. You have two ways forward. Changing the retry to one of the permitted fallback models is the fix that keeps the token. If you need the model you originally chose, drop the token and retry without it. The response is a 400 `invalid_request_error`.